A `tool_result` block reports the outcome of one computer use call back to Claude. After executing the calls from `computer_toolset_20260801`, the application adds a new `user` message to the Messages API conversation. That message holds one `tool_result` per `tool_use` block, and all results for the turn go into it together. The `tool_use_id` on each result repeats the `id` of the call it answers. Here is the reply to a turn with a single click:

```json
{
  "role": "user",
  "content": [
    {
      "type": "tool_result",
      "tool_use_id": "toolu_01HqCF3nJ4Vzr8sTkPZ2wxYA",
      "toolset_name": "computer",
      "content": [{ "type": "text", "text": "OK" }]
    }
  ]
}
```